Once a competitive analysis brief is finished, it can lead to further deliverables. Claude is told to offer a monitoring plan for competitive moves, a "how to win against [competitor]" guide, battle cards that sales can use in competitive deals, and a one-page executive summary, and to check whether the user wants more depth anywhere. These actions are step 4, Follow Up, of the competitive-brief skill in the product-management plugin from anthropics/knowledge-work-plugins.